**Q: Debugging replies from Claude on Vertex AI that end at different points. What makes it stop generating?**

After generating each token, Claude checks three conditions to decide whether to continue:

- **Max tokens reached:** it has hit the limit you specified in the request on how many tokens it can generate.
- **Natural ending:** it generated an end-of-sequence token, a special signal rather than visible text, which indicates it has reached a natural conclusion.
- **Stop sequence:** it encountered a predefined stop phrase.

To see why a particular reply ended, look at the stop reason in the response that Google Cloud's Vertex AI returns to your server. It reports why the model stopped generating.